**Example workflows for custom Claude Code subagents**

Custom Claude Code subagents can be built for workflows like code review and documentation generation. Those two are examples, not a complete list. In either case the subagent, an isolated assistant with its own context window, performs the delegated task apart from the main conversation and then returns a focused summary of just the information needed.